**`BetaToolUnion`: web, advisor and tool search members**

`BetaToolUnion` is the union of tool types in the Claude beta Messages API. Among its members are two web tools that share the `20260318` suffix (one for web search, one for web fetch), an advisor tool, and a pair of tool search tools, one named for BM25 and one for regex:

```
BetaWebSearchTool20260318
BetaWebFetchTool20260318
BetaAdvisorTool20260301
BetaToolSearchToolBM25_20251119
BetaToolSearchToolRegex20251119
```

The union holds many other types as well, including earlier-numbered versions of the web tools.